A colleague told Lukas, a QA engineer, that he could attach a repository straight from the **+** menu in a Claude chat. He opened the menu and found no GitHub entry at all.

The **Add from GitHub** option belongs to Claude's GitHub integration, and a chat shows it only once the user's GitHub account is connected to Claude. Lukas connects his like this:

1. Open the integration's page at https://claude.ai/customize/connectors/integration-github.
2. Select **Connect** or **Add**, depending on which one the page shows for GitHub.

When he reopens the **+** menu, **Add from GitHub** appears. On Team and Enterprise plans, connecting works only while GitHub is turned on for the organization. If the page won't open or won't let him connect, someone who manages the organization's settings can turn it on in **Organization settings > Connectors**.